Bypass permissions is the Claude Code permission mode that skips all checks. Permission modes set what Claude may run without asking, and this one removes the checks entirely. It is the equivalent of the `dangerously-skip-permissions` flag. Run it only inside an isolated container or virtual machine, which is the one kind of environment where the mode belongs.